A user who tells Claude Code "add a command" or "create a slash command" is using one of the phrases that bring in a particular skill. So is someone who wants to "write a custom command", "define command arguments" or "organize commands", or who asks about "command frontmatter" or "bash execution in commands". Requests involving YAML configuration, namespacing, file references in commands, or best practices for developing commands have the same effect. In each case the skill Claude Code activates is command-development, from the plugin-dev toolkit.